**A blank federation audience and what it means for your JWTs**

A blank audience on a federation rule makes the rule expect `https://api.anthropic.com`. That matters in Linked billing (Claude Platform OAuth, beta), where the back end sends an identity provider JWT to two places: federation for the Claude API, and `auth.claude.com` as the client assertion. The client assertion needs exactly one audience, the app's **Expected audience**, which usually isn't the value the blank rule wants. One token therefore usually can't do both jobs. Ask the identity provider for a separate JWT for each audience.